**Acting on a mixed curve**

A mixed curve is the Claude API effort sweep result in which some tasks changed outcome between `output_config.effort` settings. The useful step is to name those tasks. They are the candidates for two targeted levers: re-running failures at higher effort, which needs a usable failure signal such as tests or a validator, and varying effort between user turns, raising it only for turns that need it.